A smart-home company lets Claude set thermostats and lights through tools. Its project is pinned to an older package version, and a tester notices that a command fired even though Claude's reply had ended abnormally.

Releases of `@anthropic-ai/sdk` before 0.121.0 run a turn's tools anyway in such cases. Code using the streaming beta tool runner (`client.beta.messages.toolRunner` with `stream: true`, which executes tool calls in the Claude TypeScript SDK) should read `stop_reason`, the field saying why a turn ended, after every turn:

```typescript
const message = await messageStream.finalMessage();
console.log(message.stop_reason);
```

`messageStream` is the stream that the runner's outer `for await` loop yields. Three outcomes need handling there: `max_tokens` on a turn containing a `tool_use` block, where the input may be truncated; `refusal`, which can cut a call off mid-input; and `schema_enforcement_failed`, where the output never matched the schema. Each should stop the loop, by `break` or by throwing, before the tools run.